Yuki built a tutoring agent in Go and keeps notes about each student in her own database table, pasting them into every new session. She would prefer a built-in way for the agent to keep what it knows.

The feature to look at is Memory for Claude Managed Agents (CMA). The Anthropic Go SDK (anthropic-sdk-go) added CMA Memory as a public beta in version 1.38.0, released on 2026-04-23. Later, version 1.56.0, released on 2026-07-02, added the `agent-memory-2026-07-22` beta header.

The date inside the header name, July 22, differs from the release date of the SDK version that added it, July 2, so Yuki should copy the value exactly. She needs at least 1.38.0 for the Memory public beta and at least 1.56.0 for `agent-memory-2026-07-22`.